"Where are we getting the most value per seat?" is the kind of question an admin can put to Claude in everyday wording, and so is "Which teams doubled their Claude usage this month?" Claude answers with charts that the admin can export and pass along to stakeholders. The feature that handles these questions is analytics chat in Claude Enterprise, which Anthropic said on July 2, 2026 could now answer a much broader set of questions.